**Does reinstalling the Claude Office add-in lose chats?**

No chats are lost when the Claude Office add-in is uninstalled and installed again, provided it still loads from the same origin (scheme, host and port) and the browser profile holding its data is unchanged. Under that condition an administrator can also swap or delete the manifest, raise its version, issue a new `<Id>` to get around the Admin Center cache, or switch a user from a sideloaded manifest to the store listing and back. None of these needs any extra step, as the `export-data` command in Anthropic's `claude-for-msft-365-install` plugin explains.